To work out whose Security posture results a past Compliance API request targeted, look at the activity that the request recorded. Calls to `GET /v1/compliance/organizations/{organization_id}/security_posture` record an activity called `compliance_api_accessed`, and the organization read is named in its `url`. That field remains useful with a parent organization key, for which the activity's `organization_uuid` is `null`.